# Code Review: A Python Script That Prices Claude API Logs

This Python function was submitted as the cost baseline for a Claude API application. The field names belong to the application's own log format.

```python
def baseline(rows, input_rate, output_rate):
    total = sum(r["all_input"] * input_rate + r["output"] * output_rate
                for r in rows)
    return total / len(rows)
```

**Approach: accepted.** The baseline should be the cheapest honest number available. History is free and comes first, and a paid baseline run comes second. Reading logged `usage` objects follows that order.

**Denominator: change required.** `len(rows)` counts requests. The rollup must be per task.

**Pricing: change required.** Merging all input hides prompt caching. Regular input, cache writes, cache reads and output are four counts with four rates. A cache write costs 1.25x the input rate at the 5-minute duration and 2x at the 1-hour duration. A cache read costs a fraction of base input, and that fraction varies by model.

```python
def baseline(rows, rates):
    total = 0
    for r in rows:
        p = rates[r["model"]]
        total += (r["input"] * p["input"]
                  + r["write_5m"] * p["input"] * p["write_5m_mult"]
                  + r["write_1h"] * p["input"] * p["write_1h_mult"]
                  + r["read"] * p["input"] * p["read_fraction"]
                  + r["output"] * p["output"])
    return total / len({r["task_id"] for r in rows})
```

The revision assumes that each row records a task identifier and that `rates` holds per-token prices. Fill `rates`, multipliers included, from Anthropic's pricing page; remembered values are not acceptable.